Running out of budget does not end a Claude Managed Agents session. Client code that treats the cap as fatal and discards the session gives up work that could have been resumed. What the platform does at the cap is stop further model requests and leave the session idle, so spending is held back while the session stays alive. The client recognizes this state by the session-level value `stop_reason: budget_reached`, and a budget update lifts it.